**Will a Claude Tag credential work for an internal API on port 8443, or for DELETE calls?**

DELETE works; port 8443 doesn't. A credential added through the Claude Tag API (beta, Claude Enterprise organizations only) applies only to HTTPS requests on port 443, with any HTTP method. The request also has to match both lists on the credential: `allowed_hosts` for the host and `path_prefixes` for the path. Matching just one isn't enough.

One more gap catches people. Credentials aren't applied to requests that domain entries don't cover, and the API accepts such hosts anyway, so a successful create doesn't prove the credential will be used. In an environment that Anthropic hosts, those requests include calls to GitHub and requests from Claude's fetch tool.